When a stream goes silent over a connection that is still open, Claude Code's streaming idle watchdog aborts it and reports `API Error: The response stopped arriving. The response above may be incomplete.` False alarms of this kind were possible before v2.1.222 on gateways set through `ANTHROPIC_BASE_URL` or `ANTHROPIC_AWS_BASE_URL`, even as the server's keep-alive pings kept coming, and updating removes them on those routes. The byte watchdog doesn't cover a gateway reached through a provider base URL, `ANTHROPIC_BEDROCK_BASE_URL` for example.